**Q: We create one domain entry per host in our Claude Tag Bundle, and now new ones are refused as over a limit. Is there a way to add another host anyway?**

Yes, there are two. The refusal is `domain_limit_exceeded`, status `400`, and it tells you that the Bundle is at its domain limit:

```text
the bundle holds as many Bundle Domains as it can
```

In the Claude Tag API, a beta for Claude Enterprise organizations only, "Bundle Domains" are the Bundle's domain entries. One fix is to delete an entry before you add the new one. The other is to add the host to an entry that already exists, choosing one whose action, ports, methods, and paths are the ones you want for that host.